A file created after a command has been wrapped is not covered by a read glob on Linux, because Anthropic Sandbox Runtime (srt) expands `denyRead` and `allowRead` patterns against what exists at that moment. The syntax itself matches macOS, so `"denyRead": ["**/build/**"]` blocks reading of each `build/` directory below the current one. While expanding, srt lists just the directories under which a match is possible; for `certs/*.pem` that is only `certs`.